**Half of our catalog images are on disk and half have public URLs. Do both use the same `source` fields?**

No. In the Claude Messages API, an image block's `source` object says where the picture comes from, and it supports two types with different fields. A `base64` source carries the picture itself, so it has `"type": "base64"`, a `media_type` such as `image/jpeg`, and the encoded `data`. A `url` source points at the picture and has `"type": "url"` plus the image's `url`.

```python
from_disk = {"type": "image",
             "source": {"type": "base64", "media_type": "image/jpeg", "data": image_data}}
from_web = {"type": "image",
            "source": {"type": "url", "url": image_url}}
```

In this Python snippet, `image_data` is a base64 string and `image_url` is the image's address. Use the first shape for your files on disk and the second for the hosted ones.